A tunnel missing from the MCP server picker for Claude Managed Agents may have been created in another workspace. The picker displays nothing outside the current workspace, and the **MCP tunnels** list in the Claude Console has the same restriction. Finding the tunnel doesn't necessarily let you modify it. Organization developers get view-only access in the Console, where tunnel management is reserved for the admin organization role.